**Same origin as sign-in, or under `tunnel.anthropic.com`**

An Owner who configures OAuth for a Claude Enterprise MCP tunnel has two places to point the token exchange. It can share an origin with **Authorization endpoint**, or it can sit under `tunnel.anthropic.com`. claude.ai refuses every other address, so a rejected entry has to move to one of those two locations. The field that enforces this rule is **Token endpoint**.